# Design note: health checks for the Claude Code self-hosted orchestrator

**Scope.** The orchestrator is the optional autoscaling process in a Claude Code self-hosted environment, which is in public beta on Team and Enterprise plans. It starts runners, the processes that execute cloud sessions, as sessions queue.

**Constraint.** The orchestrator's `/healthz`, served on its health port, answers `200` whenever the process is alive. The status code therefore can't tell a working orchestrator from one whose polls are failing. That information is in the body: `connected` reports whether the most recent poll succeeded, `last_error` holds the reason when it didn't, and `queue_counts` breaks spawn requests down by state.

**Decisions.**

- The HTTP readiness probe targets `GET /readyz`, which puts the poll result in the status code: `200` when the most recent poll succeeded, `503` otherwise. This endpoint requires Claude Code v2.1.341 or later.
- Alerting on failing polls is gated on the `connected` field of `/healthz`. That field is also valid for gating readiness.
- The `200` from `/healthz` is treated only as evidence that the process is alive.

**SCM connector fields.** The SCM connector is a WebSocket connection from the orchestrator to Anthropic's control plane, designed to let hosted pre-session flows reach an internal GitHub Enterprise Server host. It isn't available, so its flags stay unset. When configured, it fills two `/healthz` fields: `scm_connector_connected`, and a `scm_connector` object with `connected`, `last_connected_at`, `last_error`, `reconnects`, and `requests_forwarded`. With `--scm-connector-host` unset, both are `null`, and no check here depends on them.